Choosing between a 400 error and a dropped block, for thinking that mismatches its conversation after compaction, takes two beta headers on the Claude API. One turns on compaction, and the other unlocks the `prefix_mismatch_behavior` field under `thinking.block_binding`. This Python request to Claude Fable 5.1 sends both; the one that the field depends on is `thinking-binding-controls-2026-08-01`.

```python
import anthropic

client = anthropic.Anthropic()
response = client.beta.messages.create(
    model="claude-fable-5-1",
    max_tokens=8192,
    betas=["compact-2026-09-04", "thinking-binding-controls-2026-08-01"],
    thinking={
        "type": "adaptive",
        "block_binding": {"prefix_mismatch_behavior": "error"},
    },
    messages=[{"role": "user", "content": "Outline a launch checklist."}],
)
```